To learn which members or RBAC groups account for the activity in each chat project, a Claude Enterprise organization can ask the Claude API to split the project rows. On Get Chat Project Usage, called with a `read:analytics` key, the split is requested through `group_by[]`, whose two valid dimensions are `rbac_group_id` and `user_id`. Anything else is rejected with a 400, and the list is capped at 100 entries. The chosen dimension's value appears as an extra field on each row, and paging still follows the `next_page` cursor.

```
GET /v1/organizations/analytics/apps/chat/projects?group_by[]=rbac_group_id
```